Because "Claude Platform" is in the name, a developer of car-wash booking software assumes the deployment on Claude Platform on AWS follows the rules they already know. The feature condenses customer comments into short tags and is classified as non-promptable. The developer intends to put all car-wash operators under one shared identifier and offer them Enterprise Frontier Safeguards (EFS) that afternoon.

One step comes first. Claude Platform on AWS counts as a cloud platform for this purpose. For a non-promptable EFS offering on any cloud platform, ask your account team which requirements apply before you create any user profiles. The allowances to serve all of the offering's end customers and to cover most of them with one profile marked as non-promptable are stated for Claude Platform. The developer contacts the account team and holds off on creating profiles until the answer arrives.